A corporate finance analyst already uses Opus 4.8 on routine spreadsheet jobs and wants a number before asking to switch models. Would a newer model be better only at its highest effort setting, or across all of them, and how much time would it save?

Anthropic's Claude for financial services page carries a customer's answer: "Claude Fable 5 beats Opus 4.8 on our everyday spreadsheet suite at every effort level — and it does it with fewer turns, finishing runs 25–30% faster." That gives her three points. Claude Fable 5 won at every effort level, it needed fewer turns (back-and-forth exchanges), and its runs finished 25–30% faster. The figures come from that customer's own everyday spreadsheet suite, so she should cite them as its result.